**Q: Every `agent.custom_tool_use` event means "run this", right? My Python handler for an async-tools session in Claude Managed Agents executes all of them.**

No. Read `evaluated_permission` on the event first. In a session created with async tools, `allow` means your client should start the custom tool immediately, without waiting for the session to go idle. `deny` means the call must not run at all. The third value, `ask`, needs an allow-or-deny decision, and an allowed custom tool starts only after the server echoes your confirmation.

```python
if event.type == "agent.custom_tool_use":
    if event.evaluated_permission == "allow":
        threading.Thread(target=run, args=(event,)).start()
```

Here `run` is your own function, which executes the tool and sends its result. A `deny` call never reaches it, and `ask` needs a separate branch.